An office manager is buying a retirement gift for a colleague who gardens. She cannot decide whether to play it safe, try something surprising or keep the cost down, and she would like to see those directions side by side.

For items bought for someone else, the shopping agent's `search-discovery` skill in Anthropic's `anthropics/commerce-agents` repository describes this kind of range. Where a spread helps, the agent is told to include one dependable pick, one meant to delight, and one that costs less. The condition matters: the three-part mix applies where a spread helps, as it does for an undecided buyer like her. The picks appear in the shortlist the agent shows through `present_products`, which holds three to six options with the recommended one first.